A security engineer at a publishing house worried that someone could point Claude Code at any web-hosted MCP server, label it with an approved name, and slip it past her list. Names are easy to copy, so she wanted approval tied to the address.

The `serverUrl` entry in `allowedMcpServers` does this. When an allowlist is set, a remote server, meaning one reached over HTTP or SSE, must match a `serverUrl` entry. A `serverName` match counts for a remote server only while the allowlist contains no `serverUrl` entries at all.

```json
{
  "allowedMcpServers": [
    { "serverUrl": "https://mcp.sentry.dev/*" }
  ]
}
```

Once that first URL entry exists, giving an unlisted remote server an allowed name no longer gets it through. Servers exempt from the allowlist check, such as the organization's `managedMcpServers` entries, still load without a match.